**What `"resumption": {"type": "enabled"}` asks for**

A Claude API request body can include this parameter next to the user message:

```json
"resumption": {"type": "enabled"}
```

It goes together with an `anthropic-beta` header set to `resumption-2026-10-08`. With both in place, the API can pause a long response and return a resumption token, which a later request uses to continue the same turn. The header and the parameter jointly switch on Resumable Messages, a feature in beta.